Auditing a spreadsheet, tracing a reconciliation break (a mismatch between ledgers) to its origin, reconciling the general ledger to a subledger, and producing a .xlsx file on disk are each handled by a skill of their own: audit-xls, break-trace, gl-recon and xlsx-author, in that order. These four skills, along with a separately listed component called gl-reconciler, are what the Claude marketplace listing shows as included in the GL Reconciler plugin.